A climbing gym chain's admin page has a panel that shows which sandbox an agent session uses. After the server upgrade the panel is blank, and the browser console reports a `400`.

Self-hosted Claude Managed Agents 0.20.0 required another beta, `self-hosted-2026-12-01`, on four reads under `/cma-server/`:

- `sessions/{id}/sandbox`
- `sessions/{id}/egress`
- `environments/{id}/sandbox_options`
- `admin/model_requests/{message_id}`

The panel calls the first one. Add `self-hosted-2026-12-01` to the `anthropic-beta` header of each request to these routes. Don't put it in the client's default headers; it belongs on the individual requests.

Timing depends on the starting release. A deployment on 0.18.0 can make the change before the maintenance window, while one on 0.17.0 or earlier adds the value after the upgrade. Without it, all four reads return `400`.